**Q: Several managed sources, and one sets `allowModsToOverrideDenyRules`. Which one decides?**

With several managed sources, Claude Code's sec-default mod also looks at `administratorPolicy`. Whatever `administratorPolicy` holds is held too, and an option such as `allowModsToOverrideDenyRules`, which lets the plugins a person installs override deny rules, is taken only where `administratorPolicy` says so as well. Setting it in another managed source alone is therefore not enough. One environment behaves differently again: a Cowork cloud session sets the option aside in the settings its organization serves.